Before opening AWS CloudTrail, a new hire at a stationery marketplace sets the region selector to wherever the team's S3 bucket lives, out of habit. She is trying to see who has been using the IAM roles that let Anthropic reach the bucket for a greeting-card writer.

For Enterprise Frontier Safeguards, in beta on Claude Platform on AWS, the bucket's location doesn't determine where to look. She switches to `us-east-2` and opens **Event history** there, and the same region applies when the bucket sits elsewhere. In that history she reviews each `AssumeRole` call into the roles that the setup created. Every one should come from the Anthropic AWS account named in the setup file; the Claude Console's setup files name `804820989669`. If some other caller shows up, she contacts the Anthropic account team.